The roadmap for a product-photo captioning tool has a line for next quarter: process each retailer's whole catalog overnight in bulk, and absorb the cost. The tool's vendor charges all Claude usage to its retailers through Linked billing, and Anthropic has limited the vendor's organization to billing customers.

That limit rules out the plan. Three features can't bill a customer under Linked billing: Message Batches, Claude Managed Agents and billable code execution. An app's own organization normally pays for them, but an organization limited to billing customers can't use them, even if it's willing to pay. Check for this limit before moving customers off their own API keys if the product depends on any of the three.

Linked billing is part of Claude Platform OAuth, a Beta Service whose behavior can change and that might not suit production.